**Is there one dictation privacy explanation for every Claude account?**

*I've got Claude Pro for my own projects and Claude for Work at the office, and I speak my prompts into the mobile app on both. Does one explanation of what data gets collected cover the two?*

No, you need to check each one. Anthropic's Privacy Center describes the personal data collected by dictation, the speak-your-prompt feature of the Claude mobile apps, separately for two groups. Commercial products include Claude for Work and the Anthropic API. Consumer products include Claude Free, Pro and Max, plus Claude Code when used with those accounts. Your office account falls under the commercial description, while your Claude Pro account falls under the consumer one.